**Changing Claude's course without losing a running shell command**

Suppose Claude is partway through a turn with a shell command still executing, and the user wants a summary instead of the integration tests. A TypeScript Agent SDK app can deliver that instruction in the same turn and keep the command alive in the background, provided Claude Code is v2.1.286 or later. Generate an ID with `randomUUID`, imported from `node:crypto`, and send an `SDKUserMessage` with `uuid`, `priority: "now"` and a human `origin`. Dropping the origin would make Claude Code interrupt the turn instead.

```typescript
import { randomUUID } from "node:crypto";

const message: SDKUserMessage = {
  type: "user",
  message: { role: "user", content: "Skip the integration tests and summarize what you have so far" },
  parent_tool_use_id: null,
  uuid: randomUUID(),
  priority: "now",
  origin: { kind: "human" },
};
```